**Review notes on a change ticket: interim access to Claude Opus 5.6**

*Ticket.* "Our organization has legacy zero data retention (Legacy ZDR) and no Anthropic account team. We filed our Verification Portal application today. Plan: call Claude Opus 5.6 under Legacy ZDR starting tomorrow. Fallback: enable 30-day retention on the default workspace."

*Comment 1, on the start date.* Claude Opus 5.6 is a Covered Model, meaning that it requires 30-day data retention unless the organization qualifies to use it with zero data retention. A Legacy ZDR arrangement doesn't qualify every organization. Four cases decide eligibility, and the first that fits applies: platform operator, cloud provider customer, organization with an account team, organization without one. (Requests that use Enterprise Frontier Safeguards, or EFS, and apps that use App Attest are outside these rules.) This team is in the last case and doesn't already qualify for EFS, so applying was correct. Filing isn't approval, though. Some applicants are turned down, and the existing arrangement covers the model only after Anthropic approves the application.

*Comment 2, on the fallback.* Pick another workspace. Some apps let people sign in with a Claude Console account and never choose a workspace, and their requests land in the default workspace. Turning on 30-day retention there would retain that traffic as well. A different workspace avoids this, and the remaining workspaces keep Legacy ZDR. Note that the setting covers the chosen workspace's requests to every model.

*Comment 3, on a possible blocker.* The Claude Console may report that retention for the default workspace is managed at the organization level. The answer in that case is also to use a different workspace.

*Outcome.* Changes requested.